Reports reach a deal's Slack channel through the team's orchestrator, which receives a `handoff_request` naming the route; the channel itself is configured under House style in the deploying team's `CLAUDE.md`. Anthropic's `diligence-grid` agent works this way and never posts directly. Two other settings also come from the team. The work-product header that `grid-writer` prepends is taken from `## Outputs`, varies between lawyer and non-lawyer reviewers, and needs the legal team's confirmation before deployment. Watch mode's request-list categories live in the corporate-legal `CLAUDE.md`, and `/corporate-legal:cold-start-interview` should be run again before a live deal.